Someone who hits a bug in one of the Claude for Teachers agent skills, for example `k12-check-for-understanding`, should write down how to reproduce it, what was expected to happen, and what actually happened. The report should also carry details of the environment and any relevant logs or error messages. All of this goes into an issue opened on GitHub, as the CONTRIBUTING.md of anthropics/k12-teacher-skills directs.